Google Kubernetes Engine (GKE) clusters cannot run self-hosted Claude Managed Agents sandboxes under the standard container runtime, `runc`. A cluster elsewhere qualifies if it meets the requirements for other clusters in every respect except the sandboxed runtime (gVisor or Kata). The sandbox values file has a matching condition, with three accepted values: `eks`, `aks`, and `generic`. One of them must be set as `platform` in `cma-values.yaml`.